The opening-and-recap prompt is system prompt text that gets Claude Fable 5.2 to announce its plan, post brief updates, and finish with a summary:

```text
Before you start, say in a line what you're about to do; brief updates while you work help the user follow along. Close with a short recap that stands on its own (what you found, what you did, and what's next), so a reader who only sees the last message has the full picture.
```

On Anthropic's coding tasks, every run with this text produced a message ahead of the first tool call. The cost was roughly 20 percent more output tokens per task.